**Resources in the Model Context Protocol (MCP)**

An MCP server makes data available to its clients through resources. The closest comparison from ordinary web development is the GET request handler in a typical HTTP server: a client asks for something, and the server returns it. Resources therefore suit any case where the client needs to fetch information from the server, such as browsing files or mentioning a document in a chat prompt.

MCP servers can also offer tools, and the two have different jobs. Tools perform actions, while resources expose data. A developer who wants a client to retrieve information, and not to carry out an action, defines a resource.

Reading a resource follows a request-response pattern. The client sends a `ReadResourceRequest` that contains a URI, and the MCP server responds with the data. The URI works as an address, telling the server which resource the client wants.

Two kinds of resource exist, and the form of the URI tells them apart:

- A **direct resource** has a static URI that does not change, such as `docs://documents`. It is used for static data.
- A **templated resource** has a URI with parameters, such as `docs://documents/{doc_id}`. It is used for parameterized queries.

Consider a server that holds a set of documents. A client that wants the list of all documents sends a `ReadResourceRequest` for `docs://documents`, an address that is the same on every request. A client that wants one particular document uses the template `docs://documents/{doc_id}` and puts that document's ID in place of `{doc_id}`.